**`helm upgrade` on our `cma-server` chart gets refused, and all I changed was one setting. The original install of self-hosted Claude Managed Agents went through cleanly. What's a likely cause?**

Check whether `cma-server-values.yaml` had a `release` line. An install succeeds without one, but the chart then refuses any later `helm upgrade`, including an upgrade that does nothing more than alter a setting.

The line sits at the top level of the values file, and its value is the release version that you used as the image tag:

```yaml
release: 1.2.3
```

Replace `1.2.3` with your version, which appears in the release archive's name after the `v`. The sandboxes chart has the same rule, so its values file, `cma-values.yaml`, needs a copy of that line.